Hana keeps her extra git checkouts in a folder next to her game project, one per feature branch. After an update in July 2026, her coding agent began stopping to ask before it moved into any of them, and she wondered whether something was misconfigured.

Nothing was wrong. Those checkouts are git worktrees, and Claude Code enters a worktree through `EnterWorktree`. Claude Code 2.1.206 (July 9, 2026) made `EnterWorktree` ask for confirmation before entering a git worktree outside the project's `.claude/worktrees/` directory. Hana's worktrees sit beside the project, so they fall outside that directory and trigger the question.

She confirms the prompt when the worktree is the one she intended. A later release, Claude Code 2.1.361 (January 6, 2027), added a "don't ask again" option to the terminal prompt for worktrees outside `.claude/worktrees/`.